An architecture firm runs a floor-plan review agent on its own machines. News arrives that a popular open-source package shipped a malicious release last week, and the firm's container image installs that package. The developer asks, "Would Anthropic have caught this when our worker connected?"

It would not. With self-hosted sandboxes in Claude Managed Agents (beta), the worker is the process you run to claim work items, and the sandbox is where tools execute. Anthropic cannot verify your worker build, and it inspects neither the sandbox image nor the runtime. A supply-chain compromise in the image, such as a tampered dependency, is undetectable from Anthropic's side.

Checking the image is the firm's job, and so is hardening it. Recommended practices include dropping unnecessary Linux capabilities, running as a non-root user, and making the root filesystem read-only. Limiting outbound traffic to required endpoints also keeps a compromised tool execution from reaching arbitrary external hosts.